The nightly job that Tomasz maintains runs Claude Code non-interactively with the `-p` flag, and its metrics have stopped arriving on the dashboard. The job log shows no complaint at all. He suspects that another process has taken the Prometheus port, but he has nothing to confirm it.

By default, Claude Code shows OpenTelemetry exporter diagnostic errors only with `--debug`, which explains the silence. Setting the environment variable `CLAUDE_CODE_OTEL_DIAG_STDERR` to `1` writes those errors, such as a Prometheus port collision, to stderr in a `-p` or Agent SDK session. It requires Claude Code v2.1.179 or later.

Tomasz adds one line to the job script, ahead of the command that launches Claude Code:

```bash
export CLAUDE_CODE_OTEL_DIAG_STDERR=1
```

His scheduler already captures stderr, so an exporter error now lands in the job log.